Inspecting a persistent memory container and then modifying it takes two requests to one URL in Claude Managed Agents (beta). The container is a memory store, and the URL ends in its ID: `/v1/memory_stores/{memory_store_id}`. A `GET` there fetches the store's details, and a `POST` there applies an update. The read is named GetMemoryStore and the change is named UpdateMemoryStore.